An engineer building a feature that writes product descriptions with an AI model tells the company's lawyer, "We're a platform, so we aren't liable for what appears on the site, right?"

The lawyer consults the currency watch in the product-legal plugin from Anthropic's claude-for-legal repository, a file listing areas of law likely to have changed since model training and last verified 2026-05-10. Under platform and intermediary liability, it makes two points about Section 230. The US Supreme Court has taken cases on it, so the latest status has to be checked. And any reliance on §230 for AI-generated content is contested. The engineer's feature produces exactly that kind of content, so the lawyer looks up the newest rulings and does not treat the defense as settled.